**How to set up the export folder in Claude for Manufacturing**

The Claude for Manufacturing plugin does not rest on a connection to the MES, the plant's manufacturing execution system. Its data foundation is a folder where the plant's existing scheduled exports arrive, on a predictable path and at a predictable cadence. Group 3 of the `onboarding` skill's interview sets it up in four steps.

1. **Say where the exports land.** The skill's question is: "Your MES and inspection reports get dropped somewhere on SharePoint or OneDrive on a schedule. Where do they land?"
2. **Review the listing.** The skill has Claude list what the folder actually contains.
3. **Confirm every file.** Claude is to infer each file's identity from its headers and then get your confirmation, file by file. An inference is never accepted on its own. The skill's reasoning is that a misidentified file does more harm than an unidentified one, because it will be joined into the dataset.
4. **Let the timing be recorded.** Each file gets a refresh cadence and a coverage window.

You can also drag a file into the conversation for a first run. It is confirmed in the same way, and its cadence is recorded as "manual, not scheduled". The skill explains the limit in one line: "That works today. The morning pulse runs on its own overnight, so it needs this file landing on a schedule or a live connector — here's the export spec for IT."

If you cannot answer yet, defer the group. Like every group in the interview, it then moves to the gaps list with the affected skills named. Setup is not blocked, and the whole interview is meant to fit into one sitting.